**Q: I practice in tribal court. I suppose I have to pick the closest category in the ai-governance-legal setup and live with it?**

You don't. When a practice fits none of the standard settings, the cold-start-interview skill in Anthropic's claude-for-legal repository tells Claude to invite a description in your own words and build your practice profile from it. Tribal court is one of its named examples, along with international arbitration, public international law, amicus-only work, academic consulting, a pro bono panel, military justice and maritime. Claude flags which template fields were filled, adapted, or left empty because they don't apply. The skill's reasoning is that "a profile built from a forced fit is worse than a sparse profile built from what's actually true."